Sam saved an update to the sales team's plugin in claude.ai, but the reps say they still get the old behavior. He has been messaging people one by one to find out what they have.

The Plugin object in the Plugins API (Claude Enterprise organizations only) settles it with two IDs. `latest_version_id` is the newest version. `served_version_id` is the version claude.ai serves to members. While the newest version is not the served one, the two differ. One case where that happens is a version saved in claude.ai that is waiting for its content scan, which fits Sam's timing.

Comparing the fields replaces the survey. Matching IDs mean members are being served the newest version, and different IDs mean they are still on another one.